The founder of a contract-review startup wants to build community skills into the app she sells, and one she likes is under the GPL. In the `legal-builder-hub` plugin (anthropics/claude-for-legal), her case is the Product-embedding deployment context, which the `cold-start-interview` skill calls the strict one. It seeds `licenses:` in `allowlist.yaml` with the same list as Personal use: `MIT`, `Apache-2.0`, `BSD-2-Clause`, `BSD-3-Clause`, `ISC` and `CC0-1.0`. It also writes this comment at the top of the file:

```yaml
## License review required before shipping — anything not on this list needs legal sign-off.
```

Strong copyleft licenses (GPL, AGPL) are deliberately excluded from the default because, the skill says, they create obligations that need legal review before shipping. The installer refuses to fetch skills under unlisted licenses, so allowing the GPL skill requires a deliberate edit to the file.